Ingrid's tool calls a weather provider that sometimes rejects requests for being too frequent. She wants the model to learn about the refusal and know what to do next, and she asks how her handler should report it.

With v2 of the MCP TypeScript SDK, a tool handler has two ways to produce a tool error, which is a result flagged `isError: true`. It can return such a result directly, or it can throw, and the thrown error's `message` becomes the result text.

The model reads tool errors, so the mcp-builder skill's SDK v2 guide in anthropics/skills says their text should explain how to recover. One message the guide offers is "Rate limit exceeded. Wait a minute before making more requests." Ingrid can throw an error with that wording from her API helper and let it propagate out of the handler.